Two tool use symptoms in the Claude Messages API point to the same setting. One is an error on a request that forces a tool call, and the other is thinking that is absent between tool calls. Both match the rules of extended thinking, the deprecated `budget_tokens` mode for earlier models: it cannot be combined with forced tool calls, and it needs a beta before thinking between tool calls is available.